# Worked example: checking a Claude Approvals classifier called `change_risk`

A developer has written a custom classifier for Claude Approvals named `change_risk` and wants to check its answers before merging it. Claude Code's `/eval-builder` command, which is in public beta, has a classifier mode for this.

**Prerequisites.** She has a Claude subscription with no `ANTHROPIC_API_KEY` set, Claude Code v2.1.346 or later, telemetry on, a full clone of a repository with bug fixes or reverts in its history, and an organization without HIPAA enabled. She also confirms the one classifier-specific condition: its `outputs` key has to use `criteria` or `ordinal` types.

**Starting the eval.** At the Claude Code prompt in her terminal, she types the command, the word `classifier`, and the classifier's name:

```text
/eval-builder classifier change_risk
```

**Supplying expected answers.** Claude helps her choose past pull requests. For each one, she states the answer the classifier should give. The eval then runs the classifier on those pull requests and counts the right answers.

**Reading the result.** A shortened summary looks like this:

```text
Right       5 of 6 answers (83%), each by more than half of its case's 3 reviews
Wrong       pr-2092 (high, expected risk = low)
```

The `Right` line says five of six answers matched, each in more than half of that case's three reviews. The `Wrong` line identifies the miss: `pr-2092` got `high`, while she expected the risk to be `low`.

**Fixing the miss.** She edits the classifier's files in her working tree and runs the eval again to see whether `pr-2092` now gets the expected answer. Each of these classifier runs counts toward her usage, the same as a code review eval.